Diego published a Claude Code plugin through his own marketplace, a `.claude-plugin/marketplace.json` file in his team's repository, and released three new versions last month. A designer on the team is still running the first one and assumed updates would simply arrive.

They don't by default. Auto-update is a per-marketplace setting on the user's side, and for an author's own marketplace it starts off. Until the designer turns it on, new versions come only when she runs `claude plugin update deploy-helper@your-marketplace` herself.

With auto-update on, Claude Code does the same work as `claude plugin update`: it refreshes the marketplace and installs the new copy when the plugin's version has changed. It does this on a delay after the session starts, so a fresh release won't be present the instant she launches Claude Code.